Executive commitment is one of eight dimensions in the AI readiness matrix of Anthropic's Enterprise AI Transformation Guide for Retail, scored from 1 to 6. A score of 1-2 ("Building foundation") describes an organization where AI is viewed as an IT project. At 3-4 ("Growing capability"), the CEO is interested but has competing priorities. The top level, 5-6 ("Transformation ready"), has the CEO championing AI with a multi-year commitment.